Step 3b of the tres-rollup-rules skill, part of the TRES Finance plugin for Claude Code, defines the proposal table. A rollup rule consolidates repetitive sub-transactions into one entry per day or month, and the skill tells Claude to list each proposed rule as one row of a numbered markdown table in chat. The columns are #, Rule Name, Wallet (id), Asset / Platform, Direction, Filter, Volume (sub-tx / tx), Interval and Validated Impact. The numbering lets the user approve rules by number. A priority hint marks more than 1000 sub-transactions HIGH, 200–1000 MEDIUM and fewer than 200 LOW.